On her first day, a new hire clones the team repository and finds that one of the shared tools in Claude Code doesn't come up as it does for her colleagues. She suspects her machine lacks a setting.

Running `claude mcp list` is the check. The project's `.mcp.json` defines MCP (Model Context Protocol) servers and can reference environment variables as `${VAR}`. When a referenced variable is unset and has no default, Claude Code prints a missing-variable warning for that server in the command's output. She can set the variable, or the team can add a fallback in the form `${VAR:-default}` so the server starts with the intended value.

A clean listing doesn't rule out every variable problem. In a remote server's `url` and `headers`, certain credential variables, such as `ANTHROPIC_AUTH_TOKEN`, read as empty and produce no warning.